The teacher plan template for social studies in Anthropic's `k12-lesson-differentiation` skill begins with a header that quotes the standard verbatim and lists the grade, state, duration and discipline. The discipline is one of history, civics, geography or economics. A learner-needs line follows. If the teacher specified needs, the line describes them; if none were provided, it reads "UDL defaults applied — sentence supports and vocabulary support across all tiers."

```markdown
**Standard:** [verbatim]  **Grade:** [X]  **State:** [X]  **Duration:** [X min]  **Discipline:** [history / civics / geography / economics]
```